**Q: Which measures can I pull through the IHME GBD connector for Claude?**

The connector, which draws on the Institute for Health Metrics and Evaluation's Global Burden of Disease (GBD) study, covers four groups of data according to its marketplace listing. The first is deaths, DALYs (disability-adjusted life years), YLLs (years of life lost) and YLDs (years lived with disability). The second is risk factor exposures and attributable burden. The third is life expectancy, healthy life expectancy (HALE), child mortality, population and fertility. The fourth is detailed injury, impairment and pathogen data. Alongside these, the connector supplies Socio-demographic Index (SDI) context, which is there for development comparisons.